A developer on a podcast production tool is adding a feature that needs one more Zoom permission from customers who connected their accounts earlier. She wants the new authorization request to ask for the addition while including what those customers already granted. The zoom-oauth skill in the partner-built Zoom plugin shows how a Zoom OAuth authorize request does this. Scopes are the permissions an app requests, and the URL gains `include_granted_scopes` along with a `scope` parameter holding the additional ones:

```
https://zoom.us/oauth/authorize?...&include_granted_scopes&scope={additional_scopes}
```

The ellipsis stands for the rest of the authorize request. In the skill's form, `include_granted_scopes` appears with no value after it, and `{additional_scopes}` is where she lists only the new permissions.